A museum's cataloging agent on Claude Haiku 4.5 works through thousands of object records, far more than one conversation can hold. Each time the window refreshes, the developer pastes in a hand-written note about where the job left off.

Claude's memory tool suits this handoff, and it pairs well with context awareness for managing transitions between context windows. Context awareness, available only on Claude Sonnet 4.5 and Claude Haiku 4.5, means the model tracks its remaining context window, or "token budget," and manages tasks against the space left. Claude Haiku 4.5 can therefore tell when room is running short, and memory is where it saves its progress.

The developer gives the agent the memory tool and adds an instruction to the prompt:

```text
As you approach your token budget limit, save your current progress and state to
memory before the context window refreshes.
```